**`sslmode=verify-full` or `require_auth=scram-sha-256`: which one for self-hosted Claude Managed Agents 0.20.0, and do I touch the stock Docker Compose string?**

Either option meets the check for the 0.20.0 upgrade, and every database connection string that uses a password should have one of them. Without either, an impostor host can collect your database password.

Your infrastructure decides the choice. `require_auth=scram-sha-256` works only if the database supports SCRAM authentication and any connection pooler in front of it does too. When one of them lacks SCRAM support, use `sslmode=verify-full`. Leave the Compose stack's own connection string alone, since it needs no change.